**`transcripts_storage_required` on attach. Meaning?**

*Claude Admin API, Enterprise Frontier Safeguards customer-owned storage. I removed `transcripts_storage` from the attach request because my bucket was refused there. Now I get `transcripts_storage_required`.*

Leaving the field out didn't get your request through, and you have two ways forward. One is to use a bucket that is able to receive Transcripts and Safety Cases. The other is to contact your Anthropic account team.

For context, Enterprise Frontier Safeguards is in beta, and the attach request is the Admin API call that sets a workspace to use your own bucket. Omitting `transcripts_storage` is the usual fallback after a bucket is refused for transcripts, and when Anthropic accepts such a request it attaches only `safeguards_storage`. The `transcripts_storage_required` error is the case where that fallback is turned down.